**Cases where the prefix check requires no changes**

The prefix check, Claude Platform's comparison of the content before each returned thinking block, asks nothing of a developer in several setups. No change is needed when Claude Code, claude.ai, or Claude Managed Agents manages the conversation history. The same holds when the Claude Agent SDK manages the history, provided the system prompt given to the SDK stays the same. Developers who call no model with preserved thinking are also unaffected.